Code running on Lambda, EC2, ECS, or EKS can reach the Claude API by trading in an identity token that AWS has signed in the OIDC format. This exchange is how Workload Identity Federation (WIF) authenticates AWS workloads to Claude Platform. For obtaining the token, Anthropic recommends a route whose reach extends to any environment where AWS credentials are present: a call to `GetWebIdentityToken` on AWS STS.